Identical `system` and `tools` are required for a pair of Claude models when one runs the prefix check on the other's thinking blocks. The prefix check is the Claude API's test that the conversation before a block is unchanged. A per-model prompt or tool set breaks it between such a pair even if it is fixed and never re-rendered. Other models in the route may keep their own `system` and `tools`, provided those stay unchanged across their turns.